**Q: First time with this. What are the steps to get Claude Code cloud sessions running on our own servers?**

You want a self-hosted environment, which executes Claude Code cloud sessions on infrastructure your organization operates. The feature is in public beta on Team and Enterprise plans and is off by default, so it has to be enabled first. Basic setup has four steps:

1. Install Claude Code.
2. Create an environment, a named destination for cloud sessions, in claude.ai admin settings.
3. Start a runner, the program on a host inside your network that executes sessions.
4. Route a first session to the environment.

When a developer selects your environment in the session-start picker, Anthropic's control plane queues the session. A runner then claims it, clones the chosen repository, and starts a Claude Code process on your host.